**If I leave `thinking:` out of a PHP request entirely, what do recent Claude models do?**

The result depends on the model you call through the Anthropic PHP SDK:

- Claude Opus 4.7 and Opus 4.8 do not think when the argument is missing.
- Claude Opus 5 has thinking on by default and runs adaptive thinking, in which Claude decides when and how much to think.
- Claude Opus 5.5, Opus 5.6 and Sonnet 5.6 always think.

On Opus 5, Opus 5.5, Opus 5.6 and Sonnet 5.6, writing `thinking: ['type' => 'adaptive']` is equivalent to omitting the argument. On Opus 4.7 and 4.8 the two differ, so send `['type' => 'adaptive']` explicitly when you want those models to think.